October 28, 2025 brought two lifecycle changes for older Sonnet models on the Claude Platform. One was a deprecation announcement, and it applied to Claude Sonnet 3.7. The other was a retirement, after which every request to the affected models fails with an error. The models retired that day were the Claude Sonnet 3.5 models.